The founder of a small consultancy is retiring, and the firm's Zoom account is still in his name. The office manager asks the developer who maintains their internal tools whether the handover to the new director can be done through the API, and what permission it takes.

The matching endpoint is "Update the account owner". According to the granular OAuth scopes reference in the oauth skill of the partner-built Zoom plugin, found in Anthropic's knowledge-work-plugins repository, it uses `account:update:owner:master` or `account:update:owner:admin`. Scopes are the permission strings the reference pairs with each Zoom API endpoint, and this one combines the `account` prefix, the `update` action and the `owner` resource. As with the other Zoom Account "Accounts" endpoints, there is no unsuffixed version. A second row for the same endpoint lists only `account:update:owner:master`.